Which values does the deploy config need? A developer has finished the Claude Console wizard for a dog-walking app's visit-recap writer and is about to close the browser tab with only her organization ID written down.

With Workload Identity Federation, the workload exchanges its identity provider's JWT for a short-lived Claude API token, and every exchange request names specific resources. She should record two IDs that the **Connect workload** wizard created: the federation rule ID (`fdrl_...`) and the service account ID (`svac_...`). Her workload passes both in every exchange, together with the organization ID. Anthropic does not search for a matching rule, so the client has to specify one.

A fourth value is conditional. When the rule covers more than one workspace, the request must also carry the workspace ID as `workspace_id`, or the exchange fails.